Friday afternoon: a developer on a sailing-school enrollment bot has finished her own AWS work, and the connection check still reports multiple failures. The fix sits with a policy team whose queue is a week long.

She is connecting an Amazon S3 bucket as customer-owned storage for Enterprise Frontier Safeguards (EFS, in beta). Her AWS organization has a resource control policy (RCP) that denies AWS STS actions to outside principals, so Anthropic's account `804820989669` needs an exception. That change often belongs to a different team, the one managing the organization's policies, which is why the request is worth filing at the very start.

Once the team has edited the policy, she clicks **Test setup** in the Claude Console's **Connect storage** dialog to confirm it. As long as a policy blocks Anthropic, the test fails at the IAM roles and displays several failed checks.